Analyzing multiple scientific papers for a research project, or looking into emerging technologies for a business proposal, asks two things of Claude: a thoughtfully planned approach and comprehensive gathering of information. To get both, a user combines extended thinking, which lets Claude explore multiple angles on complex problems, with the research feature, which synthesizes many sources into a report.